Egress, meaning outbound network traffic, is unrestricted by default in a Claude Managed Agents self-hosted sandbox. The container reaches whatever your VPC or firewall allows, and narrowing that is your job. `web_search` and `web_fetch` sit outside those rules because they run on Anthropic's servers. They are governed by the agent toolset settings `enabled`, `allowed_domains` and `blocked_domains`, together with the organization's web settings on the Console's Capabilities page.